Inside a birdwatching app sits a hand-written allowlist. It names the Claude models that the developer believes can work with photos stored ahead of time, and every other model gets the photo re-uploaded with the request. Her router switches between `claude-haiku-5-5` and `claude-opus-5-6`, and the list needs constant edits.

She can remove it. The stored photos live in the Files API, whose availability isn't tied to particular models. Wherever a platform lists Messages API or Managed Agents support for the Files API, that support covers all models.

Two checks remain. The first is file type: a `file_id` works in a Messages request on models that support that type, and all current Claude models support images. The second is platform: Microsoft Foundry (hosted on Anthropic) lists only the Messages API. The Claude API, Claude Platform on AWS, and Claude Models on Google Cloud (Anthropic managed) also list Managed Agents.